**Say I bring my own reading for an ELA lesson. Does the k12-lesson-plan-creation skill check whether it suits the grade, or does it simply build around whatever I hand it?**

It includes a check. The English Language Arts sequence of the `k12-lesson-plan-creation` skill, in Anthropic's k12-teacher-skills repository, has a text complexity step. When an anchor text has been identified, whether it came from the teacher or from the Learning Commons Knowledge Graph, Claude is told to note whether the text's Lexile falls in the correct CCSS grade-band range. A text outside the band is to be flagged. The step is conditional on there being an anchor text, and it comes third, after the standard and learning component lookups.